Before a deal can be tested against a fund's criteria, nine groups of facts are collected: company (name, location, sector/subsector), description (1-2 sentences on what it does), financials (revenue, EBITDA, margins, growth rate), deal type, asking price or valuation (multiple, with enterprise value if stated), seller motivation (why selling now), management (rolling or exiting), key customers (concentration risk) and key risks (obvious red flags). Claude takes them from the confidential information memorandum (CIM), teaser or description provided. This extraction is the opening step of deal-screening, a skill in Anthropic's private-equity plugin in anthropics/financial-services.